Priyanka maintains a support tool on AWS that keeps notes about each product line as small text documents in a memory store. One note is out of date and badly named, and she had planned to delete it and create a replacement.

The beta Update a Memory endpoint on Amazon Bedrock edits the existing note instead. A memory is a text document at a path inside a memory store, and it is updated with `POST /anthropic/v1/memory_stores/{memory_store_id}/memories/{memory_id}` on the host `https://bedrock.$AWS_REGION.amazonaws.com`. One request can replace the content, rename the memory through a new path, or do both:

```bash
curl https://bedrock.$AWS_REGION.amazonaws.com/anthropic/v1/memory_stores/$MEMORY_STORE_ID/memories/$MEMORY_ID \
    -H 'Content-Type: application/json' \
    -H 'anthropic-version: 2026-10-21' \
    -H 'anthropic-beta: managed-agents-2026-04-01' \
    --aws-sigv4 "aws:amz:$AWS_REGION:bedrock" \
    --user "$AWS_ACCESS_KEY_ID:$AWS_SECRET_ACCESS_KEY" \
    -H "x-amz-security-token: $AWS_SESSION_TOKEN" \
    -d '{"path": "/products/routers.md", "content": "Model R2 replaced model R1."}'
```